`user-profiles-billing-2026-10-01` is the beta header for Linked billing, a Claude Platform OAuth feature that is available in beta on the Claude API. The header isn't required on every call: only requests that send `billing_policy` need it. A request that leaves out `billing_policy` doesn't have to carry this header.